Questions about where ad budget should go, how to scale what is working, or how to cut what is not are among the cases that one part of the AdWhispr Ads & Marketing Agent plugin addresses. It shifts budget away from losers and toward winners, using evidence and requiring explicit approval. In the plugin's Claude marketplace listing, this item is named budget-reallocation.